Priya has a Claude Managed Agents prototype that triages bug reports well on her laptop. Her manager wants it in customers' hands and asks what is still missing around the agent loop.

The Claude Cookbook tutorial on Managed Agents production setup, published April 8, 2026, names five pieces to have in place before real users arrive:

1. MCP (Model Context Protocol) toolsets, so the agent can talk to a SaaS API without each call passing through her application.
2. Vaults, which hold each end user's credentials separately.
3. Webhooks, which drive human-in-the-loop work without a long-lived HTTP connection.
4. Resource lifecycle verbs (list, retrieve, update, archive, delete) for whatever the workspace accumulates.
5. Inference geography pinning with `inference_geo`, for cases where compliance requires model requests to run in a specific region.

Priya can turn these five items into her launch checklist.